**`stop_sequences`**

`stop_sequences` is an optional array of custom strings in a Claude API request, including the `params` of a beta Message Batch request, that cause the model to stop generating.

```json
{"stop_sequences": ["END"]}
```

When the model encounters one of them, the response's `stop_reason` is `"stop_sequence"` and its `stop_sequence` field holds the string that matched. A turn that finishes naturally reports `stop_reason` as `"end_turn"`.